**Who decides when a deprecated MCP feature is actually removed**

Taking a Deprecated feature out of the Model Context Protocol (MCP) specification is a Core Maintainer decision made while a release is being prepared. That decision can come some time after the feature first qualifies for removal, so a feature may stay in the specification past that point. The point of first eligibility is called the feature's earliest removal, and existing implementations SHOULD have migrated before it arrives.